**Replaying a thread with hand-placed breakpoints**

A replay sends the full conversation in a new create request (`"thread": {"type": "create"}`) to restart a message thread, a Claude API beta enabled by `message-threads-2026-08-12`. If you placed `cache_control` breakpoints on message blocks yourself, clean them up first: take them off the earlier messages and keep one on the last block. Doing so holds the request within the limit of 4 breakpoints that applies to any request with `thread`.